**Q: I'm asking Claude for a 0 to 10 relevance score per document. Calling `float()` straight on the reply feels fragile. How do I turn the replies into a top-k list safely?**

The ranking code in the Claude Cookbook's Summary Indexed Documents example, which scores summaries with `claude-haiku-5-5`, searches the reply for a number and uses 0.0 when none is found:

```python
match = re.search(r"\d+(?:\.\d+)?", get_text(response))
ranked_score = float(match.group()) if match else 0.0
ranked_scores.append(ranked_score)
```

The pattern accepts integers and decimals, and `get_text` is the guide's helper for reading the reply's text. Once every summary has a score, NumPy sorts the positions, reverses them to put the highest first, and keeps `top_k`:

```python
ranked_indices = np.argsort(ranked_scores)[::-1][:top_k]
return [(self.documents[i]["id"], ranked_scores[i]) for i in ranked_indices]
```

The result is a list of (document id, score) pairs.